# The Postman Connector in the Claude Marketplace

The Claude marketplace carries a listing for a Postman connector, summed up in one line: "Give API context to your coding agents." An "Add to Claude" link on the listing is how the connector is added to Claude.

Behind the connector is Postman's MCP server. The listing describes its purpose this way: "With Postman's MCP server, you can prompt AI to automate work across your Postman collections, environments, workspaces, and more." In this description, the user writes a prompt and the AI automates the work on Postman objects.

The listing then names the connector's tools, which are the individual operations it offers. Each tool name joins a verb to a type of Postman object. The first two object types in the quoted description, collections and environments, have the largest sets of tools, with five each.

For Postman collections, the tools are `createCollection`, `updateCollection`, `deleteCollection`, `getCollection` and `getAllCollections`.

For Postman environments, the tools are `createEnvironment`, `updateEnvironment`, `deleteEnvironment`, `getEnvironment` and `getAllEnvironments`.

The two sets mirror each other exactly. Each has a create tool, an update tool, a delete tool, a get tool named in the singular, and a "getAll" tool named in the plural. Someone who knows the five collection names can derive the five environment names by swapping the noun.